**Sorting traffic by who is allowed to pay**

When you route Claude API requests between customer-paid and self-paid paths under the linked billing beta, two kinds always go on the self-paid path. That path is closed if Anthropic has limited your organization to billing customers. Misrouting one kind gives a `400 invalid_request_error`, fixed by sending it as your operator service account, billed to you. Misrouting the other gives `invalid_request_error` inside an `errored` batch result. The first kind uses billable code execution features, and the second is any request in a Message Batch.